One all-purpose script was the plan at a toy manufacturer: it would show how Claude is configured in each Slack channel, compare that with the team's saved configuration files, and name whoever last edited a value. The developer soon found that these are separate questions.

Claude Tag has a tool for each. A settings audit through the Claude Tag API shows what applies in each channel, where each value comes from, and where Bundles (named sets of access such as connectors and repositories) are attached. Comparing channels with the saved files is the job of syncing settings from version control. The person behind a change appears in Claude Tag Activity Feed events.

The Claude Tag API is a beta limited to Claude Enterprise organizations. The audit portion runs with an Enterprise Admin API key that carries only the `read:claude_tag` scope.